**Naming the workload after `CLAUDE_RUNNER_ORDER_ID`**

`CLAUDE_RUNNER_ORDER_ID`, the spawn request's order ID, is what a `spawn-runner` hook should name its runner workload after in Claude Code self-hosted environments (public beta on Team and Enterprise plans). An already-exists answer then means the same request was redelivered, so that answer alone counts as success. Print any other answer to stderr and exit 1, or call `permanent`, the hook's own helper that prints a reason and exits 2, if no retry can fix it. With a `job.yaml` holding only the workload:

```bash
if ! out=$(kubectl create -f job.yaml 2>&1); then
  case "$out" in
    *AlreadyExists*) ;;
    *) printf '%s\n' "${out:-kubectl create failed}" >&2; exit 1 ;;
  esac
fi
```